TextBlock, ThinkingBlock and ToolUseBlock are among the block classes that the Anthropic Ruby SDK places in `message.content`, the array holding a Claude API response. One array can mix several classes. Only a TextBlock answers to `.text`; calling that method on any other entry raises `NoMethodError`. Safe code therefore looks at the block's type, a Symbol, before it reads anything.

```ruby
message.content.each do |block|
  next unless block.type == :text
  puts block.text
end
```